## Pairing session: "Where do the memories really live?"

Two engineers look at a self-hosted Claude Managed Agents environment, where tools execute on their own machine and the Python SDK's `EnvironmentWorker` serves a session with a memory store attached. (The TypeScript and Go workers behave the same way; the feature is absent on Claude Platform on AWS and Claude Models on Google Cloud (Anthropic managed).)

**Ines:** I can list the memory files under `/mnt/memory/` on this box. Is this disk now the real store?

**Tomas:** It's a working copy. Anthropic's side stays authoritative. You still get memory versions and redaction, and you can view or edit memories in the Console, just as with a cloud session.

**Ines:** I was searching the event stream for a special memory event and found none.

**Tomas:** The agent reaches memories through its everyday file tools: `read`, `write`, `edit`, `glob`, `grep`. Those calls show up as ordinary tool events. The worker makes it possible by adding each store directory to `allowed_roots`.

**Ines:** And a store the agent should only consult?

**Tomas:** Attach it with `access: "read_only"`. The worker adds that directory to `read_only_roots`.

**Ines:** Suppose the process goes away while the agent has just edited a file.

**Tomas:** It depends on how. A cancelled worker skips the final sync, but it does upload the changed files and remove the directories. A killed worker does no teardown whatsoever. Edits that hadn't synced are lost, and the directory stays on disk.

**Ines:** So after a kill I have a chore.

**Tomas:** Yes. Delete the leftover directory under `/mnt/memory/` before the next session that attaches that store, because the worker refuses a work item whose store path is occupied.